A bucket used by an Enterprise Frontier Safeguards (EFS) workspace becomes tied to that workspace's organization, and you can't delete the bucket's storage destination afterward. Treat this tie as permanent. In the EFS beta on Claude Models on Google Cloud (Anthropic managed), ask your Anthropic account team first if you want to move to another bucket. Contact them as well before connecting a different bucket when the Claude Console refuses yours.